At activation, External Storage may be found to use the IAM role names of a particular version of Anthropic's setup template, and that version can be read later in Terraform. When none was recorded, as with storage not on S3 or not activated yet, the result is null. The Anthropic Terraform provider exposes this value on its `anthropic_beta_external_storage` data source as `setup_template_version`.